**What to check after `plugin_not_available`**

`plugin_not_available` is a plugin error in the Claude Tag API, which is in beta and offered to Claude Enterprise organizations only. Its status is `400`, and it means that at least one ID being added to a Bundle names no plugin your organization can add. Compare every ID in `error.details.plugin_ids` with the conditions for adding plugins. Timing matters as well: when the plugin was only just uploaded, wait for its content scan to finish and try again.